**Now that Cowork has its own browser, has it replaced Claude in Chrome for me? I've used the extension for a while.**

It hasn't. Claude Cowork includes a built-in browser that needs no installation and is fully separate from your own browsing, but it is the default only for people new to browser use. Since you already use Claude in Chrome, the extension remains your default, and Claude keeps working in your own browser, where you're already signed in. Both options stay available in Cowork. To change the default at any time, go to Settings → Cowork → Preferred browser.